Claude Sonnet 5.6 is the model that now fills the Sonnet slot on Claude Platform, taking over from Claude Sonnet 4.6, which has become a legacy model. The older model remains available under the Claude API model ID `claude-sonnet-4-6`, but Anthropic suggests that developers consider migrating. For teams making that move, the Claude Sonnet 5.6 migration guide includes a section titled by its starting point, migrating from Claude Sonnet 4.6, that covers what changes between the two versions.